**Clearing a link warning about a managed policy file**

When a Claude Code managed policy file is deployed as a link whose target lies outside the system directory, or whose target Claude Code couldn't confirm is inside it, a warning naming the file appears in `/status` and in `claude doctor`. Enforcement is unaffected, since Claude Code follows the link and applies the policy it finds. The fix is to retarget the link to a file within the system directory, such as `/Library/Application Support/ClaudeCode/` on macOS. Any file-based policy file may be deployed this way, as a symbolic link.